Two of Anthropic's top-tier options show similar test scores, and Tomás, who runs a research consultancy, cannot tell which to pay for. Anthropic acknowledged in its July 24, 2026 model selection article that the choice between Opus and Fable may not seem clear on the surface, because both excel at coding, long-running agents and knowledge work. It said that in real-world situations, larger models such as Fable tend to have more wisdom, creativity and writing skill despite benchmark scores similar to models such as Opus. The rule of thumb it offered depends on his own results. If his evals or internal testing show Opus struggling on some tasks, Fable is the answer. If Opus already clears his quality bar, its speed and price profile may make it the better choice.